A dog-grooming booking service is about to connect its separately hosted scheduling app to an agent server inside a Kubernetes cluster. The quick idea is to expose port 8400 and let the shared proxy retry failed requests and cache replies.

Neither part is safe with self-hosted Claude Managed Agents. The server speaks plain HTTP on port 8400, and requests from applications carry the server API key. Before any client outside the cluster connects, place a load balancer or ingress that terminates TLS in front of the `cma-server` Service.

Configure that front end so that it:

* forwards request paths and headers unchanged
* passes responses through unbuffered
* never caches a response
* never resends a `POST` that a server already accepted

The shared proxy's caching has to be off for this route, and its retries must leave accepted `POST` requests alone.